**Troubleshooting: one entity appears under several names after extraction with Claude**

*Symptom.* You extract entities document by document, following the Claude Cookbook knowledge graph guide in Python, and the combined list holds the same person or thing twice. In the guide's run with `claude-haiku-5-5`, the PERSON list contained both "Buzz Aldrin" and "Edwin Aldrin".

*Cause.* Documents name things differently, and raw extraction returns those surface forms (the names as written). This is expected at that stage. The guide's corpus, six short Wikipedia summaries about the Apollo program, was picked because the articles mention overlapping entities under slightly different names, which gives the next stage real work to do.

*Find where each name came from.* The extraction loop stores a `source_doc` field with every record and skips a document that raises `anthropic.APIError`. Here `extract` is the function that makes the Claude call for one text.

```python
for doc in documents:
    try:
        result = extract(doc["text"])
    except anthropic.APIError as e:
        print(f"Skipping {doc['title']}: {e}")
        continue
    for ent in result.entities:
        raw_entities.append({**ent.model_dump(), "source_doc": doc["title"]})
```

Compare the `source_doc` values of the two names to see which articles produced them.

*Fix.* Run entity resolution before assembling the graph. In this stage Claude collapses the variants into canonical nodes, one per real-world entity, and replaces brittle string-similarity heuristics. The in-memory graph and the multi-hop queries, which serialize subgraphs back to Claude, are built afterwards.

*Check the descriptions.* The extraction prompt must request a one-sentence description of each entity, grounded in the document being processed. Those descriptions are what later disambiguates entities with similar names, so keep that instruction if you edit the prompt.